**Claude Science and its place among Claude products**

Anthropic's Claude Science product guide describes Claude Science as the surface built for scientists. A "surface" here means one of the products through which people work with Claude. The guide places the other Claude products around it, covering the document, software and enterprise work that surrounds scientific discovery, and it states that most life sciences organizations deploy more than one.

Claude Science is an application for the parts of research that happen digitally. These include reviewing literature, designing experiments, analyzing data, generating figures and producing writeups. For every artifact, the application tracks provenance, meaning the record of where that artifact came from. The purpose of this tracking is that results can be reproduced and defended.

The application is installed locally, on macOS or Linux, and sits next to the lab's data and compute. From there it dispatches work to other compute, with three targets: SSH, SLURM or cloud compute.

Domain capabilities ship with the product. They span genomics, single cell, proteomics, structural biology, cheminformatics and more. The people who mainly use Claude Science are computational biologists, bioinformaticians, research scientists and principal investigators (PIs). Other groups in the same organization, such as those writing documents or maintaining software, are served by the other Claude products that the guide describes.